A study app that quizzes students on one textbook chapter resends that chapter, perhaps 50KB of text, with every question it passes to the Claude API. The chapter stays the same and only the question changes. Placing the chapter in the `system` parameter, the question in `messages`, and `cache_control` on the request applies prompt caching, which lowers the price of the cached chapter after the first, full-cost request. The TypeScript SDK call looks like this:

```typescript
const response = await client.messages.create({
  model: "claude-opus-5-6",
  max_tokens: 16000,
  system: chapterText,
  cache_control: { type: "ephemeral" },
  messages: [{ role: "user", content: "Write three quiz questions on this chapter" }],
});
```